Guiding an attendee through a meeting join on iOS, and leaving support staff something to triage afterward, calls for three measures in the Zoom plugin's Meeting SDK guidance. Permission prompts at attendee join are strict. Callbacks for the waiting room and for status drive the guided user experience. Diagnostic events are recorded at the app level. The partner-built plugin, hosted in Anthropic's knowledge-work-plugins GitHub repository, lists this combination as Scenario 1, the telehealth client app.